Thinking blocks are the `content` blocks in which the Claude API returns Claude's reasoning, and their `thinking` field isn't guaranteed to hold text. With `display: "summarized"`, that field normally carries a summary, yet the summary can be missing from a response that completed with no problem. Parsers, loggers and renderers should therefore accept `""` on every read. A block like the one below is still valid because it has a `signature` (the encrypted full thinking), and it goes back to the API as usual.

```json
{"type":"thinking","thinking":"","signature":"EqQBCgIYAhIM1gbcDa9GJwZA2b..."}
```